One product shows Claude's summary of a fetched article exactly as the API returned it; another rewrites the summary and merges it with in-house text. The first should credit the original source with citations. The second should decide how to display them by consulting its legal team, as is the case for any modification of API outputs before end users see them. Claude's web fetch tool supplies passage-level references only when its `citations` parameter is enabled.